**Q: What is "Legacy ZDR" on Microsoft Foundry, and does having it settle retention for every Claude model?**

Legacy ZDR stands for legacy zero data retention, a data handling arrangement for Claude in Microsoft Foundry. It isn't automatic: a customer has to request it, has to be eligible, and needs Anthropic's approval.

Covered Models are a separate matter. This group, which includes Claude Opus 5.6, requires 30-day data retention unless the customer qualifies to use the models with zero data retention, and the account team is who to ask about qualifying. Anthropic's guidance titled Legacy zero data retention on Foundry covers using these models from an Azure subscription that has Legacy ZDR.